"Option A wins, 6.8 to 6.5" gives a reviewer no basis for deciding how much to trust the result, and a general remark that the ranking depends on the weights is too vague to help. What a reviewer can use is the flip point, the exact weighting at which a different option takes first place, stated in figures. For any trade study whose winner changes, the Claude for Manufacturing plugin's trade-study-report skill instructs Claude to report that flip point.